**The request succeeds, but Claude didn't think**

A call to Claude Opus 4.5 returns normally, yet the `content` array has nothing of type `thinking`, even though the request asked for thinking. Check the last item in `messages`. If it's an `assistant` message, the request carries a prefill, text that Claude continues. For Claude 4.5 and earlier models, the Claude API handles a prefilled request as if thinking were off and raises no error about it. The setting being disregarded here is extended thinking, `thinking.type` set to `enabled`.